**With both `~/.aws` credentials and a Bedrock token on my laptop, which one does `ant` use?**

The `ant` CLI uses the default AWS credential chain unless `AWS_BEARER_TOKEN_BEDROCK` is set, in which case it authenticates to Amazon Bedrock with that bearer token. In the latest `ant`, `ANTHROPIC_BEDROCK_REGION` directs the request to Bedrock:

```bash
AWS_BEARER_TOKEN_BEDROCK="your-bearer-token" \
  ANTHROPIC_BEDROCK_REGION=us-west-2 \
  ant messages create \
    --model us.anthropic.claude-opus-5-6 \
    --max-tokens 1024 \
    --message '{role: user, content: "Hello!"}'
```

Several settings override the region and can route the call elsewhere, so leave them unset: `ANTHROPIC_API_KEY`, `ANTHROPIC_AUTH_TOKEN`, an `ant` profile (`--profile` or `ANTHROPIC_PROFILE`), Workload Identity Federation variables, and other cloud platforms' settings. Running `ant auth status` with the same region setting should show the `Bedrock` row as `(active)`. Claude Opus 5.6 is a Covered Model, so meet its data retention requirement first.